**My Max plan comes with monthly API credits. Will those cover me when I go over my limits in Claude Code?**

They won't. Two different things have similar names here. Monthly API credits are included with the Max and Ultra plans. Usage credits are the pay-as-you-go balance that lets Pro, Max, and Ultra subscribers keep working after their included usage limits run out. The two are separate, and your monthly API credits don't apply to usage credits in Claude, Claude Code, or Claude Cowork. To continue in Claude Code past your plan's limits, you need to enable usage credits and purchase them.